# Questions Skill Authors Ask About What Goes in SKILL.md

SKILL.md is the file that describes a Claude skill and carries its instructions. These answers follow Anthropic's "The Complete Guide to Building Skills for Claude."

**How long should SKILL.md be?**
The guide's figure is under 5,000 words. To get there, move detailed docs into `references/` and link to them instead of including them inline.

**Should a critical validation be written as an instruction?**
The guide suggests considering a bundled script that performs the checks programmatically. It reasons that code is deterministic and language interpretation isn't, and it cites the Office skills as examples of the pattern.

**Where does encouragement to be thorough work best?**
In user prompts, according to the guide, which notes that adding it there is more effective than adding it to SKILL.md. The text counters what the guide calls model "laziness" and appears under a "Performance Notes" header with three lines: "Take your time to do this thoroughly," "Quality is more important than speed" and "Do not skip validation steps."

**Can a description say when not to use a skill?**
Yes. Such statements are called negative triggers, and they are one fix for a skill that loads for unrelated queries. In the guide's example, a skill for advanced data analysis of CSV files, covering statistical modeling, regression and clustering, ends its description with "Do NOT use for simple data exploration (use data-viz skill instead)."

**How exact must MCP tool names be?**
They are case-sensitive. An MCP server connects Claude to an outside service, and when a skill loads but its MCP calls fail, the guide advises checking the server's documentation to confirm that the skill references the correct tool names.